A developer at a property management company wraps every network call in the same rule: on a server error, send it again. When publishing a tenant-letter helper for Claude, that rule fires after a `503`.

Plugin creation needs different handling. In the Plugins API (Claude Enterprise organizations only), a `503` `registration_pending` from `POST /v1/organizations/plugins` means that the plugin now exists but its registration did not finish. The create request should not be resent. She should take `details.plugin_id` from the error and upload the same files as a version of that plugin, using `POST /v1/organizations/plugins/{plugin_id}/versions`.

Any other `5xx` is ambiguous, because the plugin might have been created despite the error. Her code should find out whether the upload was stored before deciding what to send next. Her blanket retry rule therefore needs an exception for this endpoint.